**Custom OIDC** is the provider type to pick in the Claude Console for an Idira Secure Workload Access (SWA) workload that uses Workload Identity Federation. Open the Workload identity page at `platform.claude.com/keys/workload-identity`, click **Connect workload**, select **New provider**, and then choose **Custom OIDC**. The wizard creates the federation rule and displays a test snippet. Copy the IDs in that snippet into the environment variables that the Anthropic SDK reads on your workload. The same issuer and rule values can be sent to the Admin API instead.